**No place for AWS, Google Cloud, or Azure variables in the cluster install**

Looking for a way to hand cloud credential variables to a self-hosted Claude Managed Agents server on Kubernetes turns up nothing, since the server chart passes none for AWS, Google Cloud, or Azure. Use your cloud's workload identity. Read the annotation's name in the chart's `values.yaml`, create a service account that has the annotation, and put the account's name in `server.serviceAccountName`. Clusters on Azure Kubernetes Service need one more value, `server.azureWorkloadIdentity`, set to `true`.